The `Turn` type describes a single step in the `transcript` array of a `RepResult`, the record of one repetition (rep) of an eval case in the hillclimb state schema (v2). Its `role` takes one of five values, and its `content` is a string whose format depends on that role.

```ts
{
  role: "system" | "user" | "assistant" | "tool_call" | "tool_result",
  content: string,
}
```

For `system`, `user` and `assistant` turns, `content` is markdown. For `tool_call` turns it holds the pretty-printed arguments, and for `tool_result` turns it holds the pretty-printed result.